The `state` parameter in Zoom User Authorization OAuth is a random value that the app sends with the authorization redirect and checks when the user returns. The Zoom plugin's OAuth flows guide, in Anthropic's knowledge-work-plugins repository, says it is required to prevent CSRF attacks. Its example creates the value in the `/auth` route and verifies it in the `/callback` route, where a mismatch gets HTTP 403.

```javascript
// /auth
const state = crypto.randomBytes(16).toString('hex');
req.session.oauthState = state;

// /callback
if (state !== req.session.oauthState) {
  return res.status(403).send('Invalid state parameter');
}
```